**`target`, `direction` and `hold` inside `goal`**

`goal` tells a `/claude-api hillclimb` loop what it is optimizing as it changes a Claude-powered app and reruns the eval. It is a key of the state file `_state.json` and has three parts:

```json
"goal": {"target": "pass", "direction": "higher", "hold": ["cost_usd"]}
```

Here `target` is `pass`, an id from the `metrics` list, and `direction` says that larger values are wanted. `hold` lists what must not move, in this case `cost_usd`, an id from the `perf_fields` list. The best round is picked against this object, not blindly against the report's headline metric.